**Production requirements for content moderation**

The Claude Cookbook guide "Content policy enforcement with Claude" sets out three things that production moderation needs. The first is determinism, meaning identical inputs yield identical decisions. The second is an evidence trail that records the rule, the assertion, and the expected versus actual value. The third is rule artifacts that are versioned and diffable and that can be replayed. The guide contrasts each of these with a weakness of asking a model for a verdict in a prompt.